**Backslashes count as slashes in web URLs**

A browser treats `\` as `/` in a web URL, and a URL policy that ignores this may read a different host than the browser does. For the browser toolset (beta, TypeScript and Python SDKs), match the browser's parsing and avoid cutting the hostname out with simple string splitting. The sample policy, not production grade, converts backslashes in `withScheme` (the URL with its scheme filled in) and then calls `URL.parse`. Its Python version calls `urlsplit` and rejects the URL on `ValueError`.

```typescript
const parsed = URL.parse(withScheme.replaceAll("\\", "/"));
const host = parsed?.hostname ?? "";
```